**Beginner question: what has to exist on Anthropic's side before my old agent can run as a managed one?**

Three pieces of setup carry an existing agent over to Claude Managed Agents (beta). Create an environment with the networking and runtimes that your agent needs. Port your system prompt and tool selection into an agent definition. Upload any local files that the agent reads through the Files API, and mount them on the session as `resources` (`Resources` in C# and Go). In Python, the first two look like this:

```python
environment = client.beta.environments.create(
    name="report-env",
    config={
        "type": "cloud",
        "networking": {"type": "limited", "allow_package_managers": True},
    },
)
agent = client.beta.agents.create(
    name="report-agent",
    model="claude-opus-5-6",
    system="You write short sales reports.",
    tools=[{"type": "agent_toolset_20260401"}],
)
```

You create both once and reuse them across sessions. On Amazon Bedrock, parts of the migration differ.